**I assumed the IRC's field teams would drop the Claude-built dashboards once the Burkina Faso pilot wrapped up, as it was only an experiment. Is that what they planned?**

No. The International Rescue Committee (IRC) did start the work as an experiment, but Anthropic's customer story reports that the Burkina Faso teams had no intention of stopping. Kristy Crabtree, the IRC's global lead of technology for programs, put it this way: "The teams were clear that the pilot will conclude, but they want to keep going." Her explanation was that the teams had come to depend on the results: "They can no longer do without the insights these analyses provide." The dashboards in question are offline HTML files for health data, built with Claude Enterprise.